An eligibility criteria comparison is a follow-up that a user can request after Claude drafts a clinical trial protocol. Claude can read each trial's full criteria on ClinicalTrials.gov, which it searches through the Clinical Trials connector. The follow-up prompt:

```
Compare our eligibility criteria with those of the similar trials you found. Show where ours are stricter, and cite each trial's NCT number.
```